When an agent is saved in Claude Managed Agents, a beta used with the `managed-agents-2026-04-01` header, the server checks the `multiagent.agents` roster against rules about the advisor, the stronger model that the agent may consult during a turn. A second `{"type": "advisor", "model": ...}` entry is not allowed, since one is the maximum per roster. Specialist agents also have to avoid one particular name, because the advisor entry takes it for itself: `anthropic.advisor`.